Diego writes Python services and has Claude Code check types and look at running processes many times a day. After an update, approval prompts appeared for commands that used to go through silently, and he suspected that his configuration had broken.

Nothing was broken. Claude Code 2.1.290 (October 5, 2026) tightened the permission checks of the Bash tool, the tool through which Claude runs shell commands, in two ways. First, the tool began asking for permission before running `pyright`, because that command was no longer treated as read-only. Second, more forms of the `ps` command began asking for approval instead of running without asking.

On 2.1.290 and later, Diego should therefore expect a prompt when Claude wants to run `pyright`, and for more `ps` invocations than before. He reads the command in the prompt and decides whether to approve it.